**When did Anthropic's `ant` command-line tool first come out?**

*Question:* I keep seeing people run `ant` to talk to the Claude API. I assumed it had been around since 2025 or so. How old is it really, and which repository is it?

*Answer:* It is newer than that. The `ant` CLI, which lives in the anthropics/anthropic-cli repository, had its initial release as version 1.0.0 on 2026-04-08. Version 1.1.0 followed a day later, on 2026-04-09, with API updates. If you are trying to work out whether a feature exists in your copy, 1.0.0 from April 8, 2026 is the starting point of the version history.